Dan, a sales team lead, handed off a quarterly outreach push and later found results aimed at a target his team had dropped two weeks earlier. He had never mentioned the change, and he had skipped reading the plan.

Four habits help when delegating a goal to Claude Duet, a proactive agent from Anthropic:

- **Share your intent.** Dan describes the result he wants and why it matters.
- **Keep the goal current.** He tells Claude Duet when his objective or priorities change, as they did with the dropped target.
- **Check the work.** He reviews the plan first, then compares the results with the goal.
- **Give feedback.** He says what was good, what to change next time, and why, which helps Claude Duet understand the goal better.